edit-content is a skill included in the Agility CMS plugin for Claude. It finds, creates, updates or translates content items in Agility CMS, with blog posts, articles, products, authors and any list content given as examples. The skill is used in situations such as a user wanting to draft new content or to change content that already exists.